The header value `files-api-2025-04-14` dates from the Claude Files API's beta period. The API is now out of beta, and older Go code that sends this header can be migrated to `client.Files` with no beta header, using SDK 1.65.0 or later. One behavior is specific to requests that still send it: they get a file's expiry time back only when an expiry was set. In Go, that expiry time is the `ExpiresAt` field of the file's metadata.